In the Claude PHP SDK's beta environments client, `archive()` takes the ID of a Claude Managed Agents environment, the object that sessions name through `environmentID:` when they are created. After the call the environment is read-only, and sessions that already exist on it continue to run. This makes it the available choice when `delete()` is ruled out, because deletion is allowed only for an environment that no session references.

```php
// Read-only afterwards; existing sessions continue
$client->beta->environments->archive($environment->id);
```